For a desktop app that helps hobbyists mod video games, Priya wrote three tool schemas from scratch: one to run shell commands, one to change files, and one to keep notes between visits. She wonders whether ready-made definitions exist, and whether using them would move the work off the player's machine.

The Claude API has Anthropic-provided tools for all three jobs: bash, text editor and memory. They are client-side tools. Anthropic defines each tool's name, its schema and the pattern in which Claude uses it, so Priya can drop her own definitions. Execution stays with her harness, the application code that receives Claude's tool calls and carries them out. Her app still runs the commands, edits the files and stores the notes. Bash and the text editor come with reference implementations from Anthropic, and for memory she implements the storage backend.